**Getting background sessions onto your LLM gateway**

If Claude Code traffic goes through an LLM gateway and you dispatch work from agent view, a research preview, the background sessions need the gateway variables too. Shell exports are the wrong home for them, since Claude Code forwards a shell-only gateway just in certain cases. A background session, which keeps running with no terminal attached, does load its settings, and it picks up gateway variables stored with them. Write the variables into a settings file's `env` block.